Every request from a subtitle-translation pipeline started failing with a 400 on the day it switched to Claude Sonnet 5.6. The TypeScript config had reasoning switched off for short lines. The developer tried capping the reasoning at a small token count, and got another 400.

Both attempts hit the same Claude API rule. Claude Opus 5.6, Claude Sonnet 5.6 and Claude Opus 5.5 accept only adaptive thinking. Sending `disabled` returns a 400, and so does `budget_tokens`, the field that sets a thinking token budget on older models. Thinking can be neither turned off nor given a budget on these three.

Two forms work: `thinking: {type: "adaptive"}`, or no `thinking` field, which yields adaptive on Opus 5+ and Sonnet 5+. The same fix written for Claude Opus 5.6:

```typescript
const stream = client.messages.stream({
  model: "claude-opus-5-6",
  max_tokens: 64000,
  thinking: { type: "adaptive" },
  messages: [{ role: "user", content: "Translate to French: See you tomorrow." }],
});
```